**Briefing: Zoom scope names that do not match their endpoint titles**

A granular OAuth scope is the permission string a Zoom API endpoint needs, and it cannot always be guessed from the endpoint's title. The cases below come from the granular scopes reference in the partner-built Zoom plugin in Anthropic's knowledge-work-plugins repository. Unless noted, each scope takes `:admin` or `:master`.

Feedback endpoints show the widest gap. List client meeting satisfaction uses `dashboard:read:meeting_survey`. Get Zoom meetings client feedback uses the singular `dashboard:read:meeting_feedback`, while List Zoom meetings client feedback uses `dashboard:read:list_meetings_feedback`. Post-event feedback is direct: `dashboard:read:post_meeting_feedback` and `dashboard:read:post_webinar_feedback`.

Among the webinar endpoints, Get webinar participants needs a list scope, `dashboard:read:list_webinar_participants`. Get webinar sharing/recording details shortens to `dashboard:read:webinar_sharing`, Get webinar details to `dashboard:read:webinar`, and List webinars keeps its name as `dashboard:read:list_webinars`.

A "List" title does not guarantee a `list_` prefix, since List the client versions uses `dashboard:read:client_versions`. Get chat metrics drops its last word in `dashboard:read:chat`, whereas Get CRC (Conference Room Connector) port usage matches `dashboard:read:crc_port_usage`. In Data Requests, listing downloadable files for an export data request shares `data_request:read:download:admin` with getting the download link for a data access request file, and that scope is listed with `:admin` only.

Information Barrier policy endpoints translate some verbs. Create becomes `information_barrier:write:policy`, remove becomes `information_barrier:delete:policy`, and get by ID becomes `information_barrier:read:policy`. Update is `information_barrier:update:policy`, and listing policies is `information_barrier:read:list_policies`.